triage-nda, a skill in Anthropic's Legal plugin (GitHub repository anthropics/knowledge-work-plugins), examines how a non-disclosure agreement defines confidential information. The definition should have a reasonable scope and not be overbroad; the wording the skill says to avoid is "all information of any kind whether or not marked as confidential". The standard exclusions, also called carveouts, should be defined. In addition, the definition should not count publicly available information or independently developed materials as confidential.